**Q: My MCP tool can't even begin until the user answers a question, but after that it runs for ages. I'd hate to keep state around while waiting for that first answer. Any way around it?**

Yes. Model Context Protocol SEP-2322 (Multi Round-Trip Requests, Final, created 2026-02-03) lets you combine its two workflows. Start in the ephemeral workflow, where the server accumulates no state and returns `inputRequests` to ask for what it needs. Once the client supplies the input, create a task, which moves the tool into the persistent workflow.

The server then stores nothing until it actually has the information needed to start processing. The switch is one-way: after returning a task, the tool cannot go back to ephemeral. The current MCP specification, not the finalized SEP, is authoritative.